A regional grocery co-op on Claude Enterprise has a small gateway that adds an extra header whenever a script touches store teams or permission sets on claude.ai. The person who wrote that rule has left, and the new maintainer is unsure whether it still matters.

The header is `anthropic-beta: ce-user-management-2026-07-13`, and it belongs to the Admin API user-management endpoints for Claude Enterprise (claude.ai) organizations. Those endpoints, covering members, invites, groups, and custom roles, left beta on August 19, 2026. From that date the header was no longer required on group and custom-role requests, which are the calls behind the co-op's teams and permission sets.

Requests that still sent the header were accepted unchanged. The maintainer can therefore leave the gateway rule in place for now and delete it during routine cleanup, without coordinating the removal with the scripts behind it.